For standard provisioning of Zoom users, where each person confirms the account by clicking a link in an activation email, the Zoom plugin in anthropics/knowledge-work-plugins points to one particular action on `POST /users`. Until the link is clicked, the example code in the plugin's user-and-meeting creation guide reports the new user's status as `'pending'`. The action that sends this email and produces this behavior is named `create`.